Hiring tinkerers, people who are interested in building, follows from the view that every role is becoming an engineering role because software can be built for it. One startup chief executive gave that as his company's position when discussing contributions from non-technical employees. The company is Clay, and the statement came from its co-founder and CEO Kareem Amin in the August 20, 2026 article "The Claude Code guide for startups."